To keep a shared results file safe, the author of a map-tile renderer's audit tool wrapped each entire worker call in a lock. The file is intact, but the parallel Claude workers now run one at a time.

The `journaled` helper in Anthropic's orchestration mode example (Claude API, Python SDK, `claude-opus-5-6`) locks far less. Looking up a prompt's key in the journal, a JSON file of finished subagent results, happens outside the lock, and so does the slow `compute()` call. Only persisting holds it:

```python
_journal_lock = threading.Lock()

result = compute()
with _journal_lock:
    journal = _load_journal()
    journal[key] = result
    temp = f"{JOURNAL_PATH}.tmp"
    with open(temp, "w") as file:
        json.dump(journal, file)
    os.replace(temp, JOURNAL_PATH)
```

Inside the lock, the helper reloads the journal, adds the key, writes a temporary file and swaps it in. `os.replace` is atomic on POSIX and Windows.